**Lucid connector: document and folder tools**

The Lucid connector for Claude, listed in the Claude marketplace, has tools for handling Lucid documents and folders. Four of them concern documents:

- `lucid_create_blank_document`
- `lucid_create_document_from_template`
- `lucid_copy_document_style`
- `lucid_get_document_metadata`

Two more concern folders, namely `lucid_create_folder` and `lucid_list_folder_contents`. Each name states the action that its tool performs.